An engineer at a game studio is porting bucket-registration commands from cURL to TypeScript. He has started a helper that stamps the credential, version and beta headers onto every call, as his shell script did.

For part of the work, that helper is unnecessary. He is setting up customer-owned storage on Google Cloud Storage, a feature of Enterprise Frontier Safeguards (EFS, in beta) that keeps Sealed Safety Data in your own bucket. The Anthropic TypeScript SDK sends your credential and the `anthropic-version` header for you. On External Storage requests, it also adds `anthropic-beta: efs-2026-10-01` automatically. An External Storage is the Admin API's record of your bucket, distinct from the bucket itself.

The `ant` CLI and the other Anthropic SDKs do the same. One case still needs manual work: workspace requests that set `inference_data_privacy` don't get the beta header, so he passes `efs-2026-10-01` himself there.